To show what a cash flow forecast looks like from raw inputs to final summary, Anthropic's Small Business plugin uses an illustrative scenario: a small services business with QuickBooks and PayPal connected. Its customers, invoice numbers and amounts are all sample data. This scenario is the worked example of the cash-flow-snapshot skill, which is part of the small-business plugin in the anthropics/knowledge-work-plugins repository on GitHub.